The `k12-lesson-plan-creation` output contract, part of an agent skill included with Claude for Teachers, requires two teacher-facing documents in every lesson package. One is the lesson plan, laid out according to the section structure of the skill's subject file. The other is the observation template, which contains instructions for using it, the look-fors (things to watch for as students work), the anticipated misconceptions, room to note what each student did, and the exit-ticket sort.